**Q: My `claude plugin eval` summary has no `W/OUT` column, and one case failed with "ablation requested but no plugin resolved". Is the comparison feature broken?**

It's more likely that Claude Code found no plugin for the case, which is the usual cause of both symptoms. `W/OUT` is the column for the baseline, meaning the runs made without your plugin. Tell the case where the plugin is by adding the path from the case directory to the plugin directory:

```yaml
plugins: ["../.."]
```

Check one exception before editing anything. If every case in the suite resumes a transcript through `context.history_file`, the missing `W/OUT` column is expected. Those cases run one arm by default instead of the usual pair with and without the plugin.